# Glossary entry: 403 Forbidden (`permission_error`) on the Claude API

**Definition.** The Claude API returns 403 Forbidden when the request is not allowed for the credential that sent it. The error is not retryable.

**Ordinary sense: an operation that is off limits.** The organization or workspace behind the credential is not permitted to perform the operation.

**Second sense: an unmet access requirement.** The organization can otherwise use the model, yet a condition such as identity verification or a region restriction blocked this request. The error message states what to do, so it should be read in full.

**Rare sense: a denial from the model server.** The request passed the API's access check and the model server then refused it. This case has fixed wording:

```
Access to this model requires an access grant your request does not have.
```

**Not to be confused with:**

- *404 `not_found_error`.* This is the normal response when the organization cannot use the requested model. A developer who expects a 403 for an unavailable model will be watching the wrong status code.
- *400 `invalid_request_error`.* This is the response when the `anthropic-beta` header, which carries beta values, holds one that the organization is not enabled for. The message is ``Unexpected value(s) `<value>` for the `anthropic-beta` header.``

**Remedy.** Open the Console and review two things: what the organization has access to, and how the workspace is set up.